**`plugins.installationSettings` in the Anthropic TypeScript SDK**

`client.beta.organization.plugins.installationSettings` is a beta resource with three methods. `update(target, { ...params })` sends POST /v1/organizations/plugins/{plugin_id}/installation_settings/{target} and returns a `BetaPluginInstallationSetting`. `remove(target, { ...params })` sends DELETE to that path and returns a `BetaDeletedPluginInstallationSetting`. `list(pluginID, { ...params })` sends GET /v1/organizations/plugins/{plugin_id}/installation_settings and returns a `BetaPluginInstallationSettingsPageCursor`. The target, meaning the path's final `{target}` segment, is positional for `update` and `remove`; `list` takes the plugin ID there.

```ts
await client.beta.organization.plugins.installationSettings.update(target, { ...params });
await client.beta.organization.plugins.installationSettings.remove(target, { ...params });
await client.beta.organization.plugins.installationSettings.list(pluginID, { ...params });
```